Eight support engineers are joining a smart-thermostat company next week, and the operations lead has blocked an afternoon to pre-create a dashboard account for each of them. The company's help bot runs on Claude Platform on AWS.

She can free up that afternoon. Each engineer assumes an IAM role with the `aws-external-anthropic:AssumeConsole` permission, opens the Claude Platform on AWS page in the AWS Console, selects a Console role, and clicks **Sign in**. The AWS Console issues a JWT (a signed token) and redirects the browser to `platform.claude.com`. On an engineer's first sign-in, the platform provisions the Claude Console user just-in-time, meaning at that moment.

To confirm it worked, an engineer looks at the bottom-left of the Claude Console sidebar for **Account managed by AWS**. The Console is then scoped to the company's Claude Platform on AWS organization.